**What unblocking a connector leaves in the feed**

Reopening a connector to member requests in Claude Enterprise, by lifting its block and doing nothing else, produces a feed entry that looks like an approval. The Activity Feed, read through the Compliance API, logs it as `admin_connector_request_resolved` with `decision` `approved`, and the number of waiting members answered, `resolved_count`, is `0`. An auditor finds no block marker on that entry, since this activity never says whether a block went on or came off. Blocks are managed through the beta Connectors API, which organizations with HIPAA readiness enabled can't use.